**Q: I'm new to this. If I add Readwise to Claude, which tools deal with the documents I keep in Reader?**

A: The Readwise plugin for Claude has six tools for handling Reader documents themselves:

```
reader_search_documents
reader_create_document
reader_list_documents
reader_get_document_details
reader_move_documents
reader_bulk_edit_document_metadata
```

Three of them find or inspect documents: `reader_search_documents` searches, `reader_list_documents` lists, and `reader_get_document_details` retrieves a document's details. The remaining three make changes. `reader_create_document` creates a document, `reader_move_documents` moves documents, and `reader_bulk_edit_document_metadata` edits document metadata in bulk. All six carry the `reader_` prefix, which marks the plugin's Reader tools; tags, highlights and exports in Reader have their own tools under that same prefix.